**Where do I configure a custom role for Security posture access?**

*I'm new to administering claude.ai. Where do custom roles get created, and which setting controls the Security posture page?*

Open **Organization settings** in claude.ai and go to the **Roles settings** page at https://claude.ai/admin-settings/roles. That is where you set up custom roles and also where you assign them to groups.

Each custom role has an **Admin permissions** tab. Look there for a row named **Security posture**. If your custom roles have that row, its **Can view** and **Can manage** settings give the role access to the Security posture page. **Owner access** appears on the same tab, but it is a row of its own and not one of the settings in the **Security posture** row.